Six years is the retention window during which activity records for a deleted file remain available from Anthropic's Compliance API. The content is a separate matter: deletion removes it, and it is gone. Someone investigating a file that now returns 404 can still review what was recorded about it, though not what it contained, by querying the Activity Feed.